**Q: We run Claude Code on Amazon Bedrock, and the Claude Code analytics dashboard shows none of that usage. Did we misconfigure something?**

Nothing is broken. When Claude Code runs on Amazon Bedrock, Google Cloud's Agent Platform, or Microsoft Foundry, it sends no metrics from your cloud back to Anthropic. As a result, neither the analytics dashboards nor the Claude Code Analytics API include that usage.

Billing follows the same split. Usage on those three platforms is charged per token to your cloud account, and the controls for limiting spend are in your cloud provider's billing console. For a per-user breakdown, you can use OpenTelemetry export, a self-hosted Claude apps gateway, or an LLM gateway.